A copywriter onboarding at a travel company finds one page that begins "Our voice is...", another saying "Emails should be...", a folder of templates and some call transcripts. He asks which best tells him how to write.

The discover-brand source ranking in Tribe AI's Brand Voice plugin for Claude Cowork measures this with its explicitness factor, weighted at 25%, second only to recency. Sources that explicitly define brand voice outrank those that merely demonstrate it. Explicit brand instructions ("Our voice is...") score 1.0. Documented tone guidelines ("Emails should be...") score 0.7. Implicit patterns in templates or examples score 0.4, and voice inferred from conversational patterns scores 0.2. On this factor his four finds line up in exactly the order he found them, from the voice statement down to the transcripts.